Sending calendar invites for a follow-up workshop, a design studio's Python script grabs the email address from every Claude Academy record it receives. It works today, and the author wonders whether every record will always describe a person that way.

That isn't guaranteed. In the Admin API's enrollments list, each enrollment (one member's record in one course) identifies the member through its `actor` object. An actor of type `user_actor` has `user_id` and `email_address`. Anthropic can add types of actor, so check the type before reading the other fields:

```python
import anthropic

client = anthropic.Anthropic()

for enrollment in client.organization.academy.enrollments.list(
    order_by="updated_at", order="asc", limit=1000
):
    if enrollment.actor.type == "user_actor":
        print(enrollment.actor.user_id, enrollment.actor.email_address)
```

With the guard, the script skips unfamiliar actors. It needs an Enterprise Admin API key with the `read:academy` scope, from a Claude Enterprise organization that doesn't have HIPAA readiness enabled.